A long generation streamed from the Claude Messages API can be stopped by the request's `max_tokens` value or by the server timeout. For requests that opted in to one beta feature, such a stream closes with a stop reason and may be resumable. The condition is a resumption token in the `message_delta` event. Client code should also be ready for a `timeout_error`, which is how the server timeout ends in certain cases. The beta feature is Resumable Messages.